Twenty request headers with 1,000-byte values would stay within the header count and the per-value cap for Claude API span export, yet exceed the 16,384 bytes allowed for all header names and values combined. Individually, a value may reach 4,096 bytes and a name 128 bytes, with no more than 20 headers. The endpoint URL may be up to 2,048 characters long. These are the size limits of an OpenTelemetry destination, the OTLP endpoint that receives the spans.